**Q: I'm new to voice AI. What is Hume's EVI, and where does Claude come into it?**

EVI is Hume AI's flagship voice-to-voice AI platform. As Anthropic's case study on Hume describes it, EVI can detect nuances in a user's tone of voice and generate responses with appropriate emotional resonance, and it supports a wide range of personalities, accents, and speaking styles. Hume integrated Claude with EVI. Founder Alan Cowen explained how the two fit: "Claude's natural language capabilities and emotional intelligence complement EVI's voice processing abilities perfectly, enabling fluid, context-aware conversations that feel remarkably human."